Ingrid runs a multi-hour Claude Code job inside a sandboxed environment, one that is isolated from the rest of her system. Twice now she has returned to find the job stalled on an approval question that nobody was there to answer.

For long-running tasks in sandboxed environments, either of two flags avoids permission blocks:

```
claude --permission-mode=dontAsk
claude --dangerously-skip-permissions
```

Ingrid adds one of them when she launches the job in the sandboxed environment.

The condition matters, because this advice is given specifically for sandboxed environments. When a teammate asks about using the same flags for everyday work on an unsandboxed laptop, the better answer is `/permissions`. That command pre-allows common safe commands, which can be checked into the team's `.claude/settings.json`. It is the recommended alternative to skipping permissions entirely, since it reduces prompts and keeps an auditable allowlist.